Fatima supports a team split between Macs and Windows machines. Her script must stop dangerous shell commands that skills run while loading in Claude Code, and she worries about two holes: commands from a shell she didn't list, and commands that slip through when her script crashes.

On the `PreSkillShellCommand` hook event (Claude Code v2.1.332 or later), which runs before these injected commands, two settings close those holes. The matcher `Bash|PowerShell` covers both tools that run injected commands. Setting `onFailure: "block"` keeps the command from running when the hook fails or times out. For macOS and Linux, with her own script:

```json
{
  "matcher": "Bash|PowerShell",
  "hooks": [
    { "type": "command", "command": "${CLAUDE_PROJECT_DIR}/.claude/hooks/guard.sh", "args": [], "onFailure": "block" }
  ]
}
```

This object goes in the `PreSkillShellCommand` array under `hooks`. On Windows, `command` and `args` need Windows values.